Gabriel, a backend developer at a streaming service, wants Claude to call Amplitude's User Profile API from his team's channel. The organization already has Amplitude connected, so he assumes the existing setup reaches every Amplitude endpoint.

Claude Tag's **Amplitude** connector entry doesn't cover all of Amplitude's APIs, and the User Profile API is one it leaves out. That API lives on its own host, `profile-api.amplitude.com`, and authenticates with a different header. By comparison, the entry's API key route presets `amplitude.com` as the allowed website and sends the key pair with HTTP Basic authentication, while its sign-in route is set to `https://mcp.amplitude.com/mcp`.

Gabriel should ask his admin to connect the User Profile API as a custom service in Claude Tag. The same approach applies to other Amplitude APIs outside the **Amplitude** entry.